**Worked example: reading knowledge graph extraction scores from Claude Haiku**

Precision is the share of extracted names that appear in a gold set, recall is the share of gold names that were extracted, and F1 combines them. The Python notebook in the Claude Cookbook knowledge graph guide (March 23, 2026) took its gold labels from `sample_triples.json` and its name variants from `alias_map.json`. Both are read from `data/`, or from `capabilities/knowledge_graph/data` if the kernel started at the repo root.

Names are lowercased, stripped and looked up in the alias map before the arithmetic:

```python
def norm(name: str) -> str:
    lower = name.lower().strip()
    return ALIASES.get(lower, lower)

tp = len(predicted & gold)
p = tp / len(predicted) if predicted else 0.0
r = tp / len(gold) if gold else 0.0
f1 = 2 * p * r / (p + r) if (p + r) else 0.0
```

With `claude-haiku-5-5` extracting and `claude-sonnet-5-5` resolving duplicate names, the sample run reported:

| Document | P | R | F1 | Recall after resolution |
|---|---|---|---|---|
| Apollo 11 | 1.00 | 0.64 | 0.78 | 0.64 |
| Neil Armstrong | 1.00 | 0.38 | 0.55 | 0.38 |

The formula confirms the first row: 2 × 1.00 × 0.64 / 1.64 is about 0.78. For the second row, 0.76 / 1.38 is about 0.55.

Precision of 1.00 means that every extracted name matched a gold name, so the loss came from omissions. The Neil Armstrong document still lacked gemini 8, korean war, nasa, purdue university and united states navy after resolution, and resolution moved neither recall figure.

The next step is the feedback loop that the harness in the `evaluation/` directory provides for taking a demo toward production: edit the extraction prompt, run the scorer again, and compare the new F1 with 0.78 and 0.55.